**"Within noise of baseline" does not govern latency work**

"Within noise of baseline" is the usual quality test in an eval hill-climb on a Claude-powered app. When the goal is lower latency, that test gives way to the quality bar the user set for the latency optimization. The two coincide in one situation only, when the user gave no bar. Two more elements of the latency optimization carry over into the loop: the tasks it sets aside and its final re-run.